**`"by_plugin"` and the `plugins` field**

`"by_plugin"` is the `installationPreference` value that lets plugins in one Claude Desktop on 3P marketplace have different levels. It needs version 20.3155.0 or later. The levels go in `plugins`, a field valid only alongside `"by_plugin"`. Each key is a plugin's name from `marketplace.json`, with the same letter case, and `"*"` covers unnamed plugins.

```json
{
  "source": "github",
  "repo": "acme-corp/claude-plugins",
  "ref": "a1b2c3d4e5f6a7b8c9d0e1f2a3b4c5d6e7f8a9b0",
  "credentialKind": "userGit",
  "installationPreference": "by_plugin",
  "plugins": {
    "deploy-guard": "required",
    "expense-policy": "auto_install",
    "old-reports": "not_available",
    "*": "available"
  }
}
```